Priya maintains a warehouse inventory assistant written in Python on the Messages API. Forklift supervisors complain that after they ask about stock levels, a spinning circle sits on the tablet for about eight seconds, and some assume the app has crashed.

The cause is how a tool loop works without streaming. The loop sends each request with `client.messages.create(...)`, waits, and gets back a finished response. During the wait, Claude picks a tool and writes its input, Priya's code runs the tool, and Claude writes the answer. Her code sees each response only once it is complete, so the interface has nothing to display while Claude writes.

Streaming addresses this. With `client.messages.stream(...)`, the response reaches her code piece by piece before it is finished, which gives the tablet something to show during the wait.